**A credential pasted into a public snippet**

An engineer at a recipe-app company accidentally publishes a code snippet containing the key that manages staff accounts. A teammate reacts by logging the engineer out of Claude everywhere and assumes that the leak is contained.

It isn't. The Claude Enterprise Admin API's beta sign-out endpoint, `POST /v1/organizations/users/{user_id}/sign_out`, leaves API keys working, including Admin API keys that the signed-out person created. An Enterprise Admin API key stops when it is deleted:

1. In claude.ai, open **Organization settings**, then **API** (`https://claude.ai/admin-settings/api-access`).
2. Delete the key in the **Keys** section.
3. If the key doesn't appear there, delete it on the API keys page of admin.claude.com (`https://admin.claude.com/api-keys`).

After deletion, a sign-out request made with that key returns 401.